**Why the Rust tracing crates are pinned to 0.33**

Each of the crates `opentelemetry`, `opentelemetry_sdk` and `opentelemetry-stdout` carries `@0.33` when a Rust application with no OpenTelemetry SDK prepares to print spans for Claude requests to the console. That number is not a free choice. It must match the version in the name of the feature enabled on the Anthropic Rust SDK crate `anthropic`, which is `opentelemetry-0_33`.

```bash
cargo add anthropic --features opentelemetry-0_33
cargo add opentelemetry@0.33 opentelemetry_sdk@0.33 opentelemetry-stdout@0.33
```

Applications already using the OpenTelemetry SDK don't need the second command.